In the Claude marketplace plugin DevExpress Blazor Components, the skill `devexpress-blazor-gauges` generates and configures DevExpress Blazor visualization components. Its scope reaches beyond gauges, since the components it handles include `DxBarGauge`, `DxRangeSelector`, `DxSankey`, `DxSparkline` and `DxMap`. One stated use of the skill is building dashboards with gauges and range selection.